Juro's MCP server, available through the Juro contracts listing in the Claude marketplace, supports several kinds of contract work. Users can search and analyse contracts, and they can build reports. They can also create contracts from approved templates, and they can edit and download documents. According to Juro, all of these tasks can be done without leaving Claude.